A backend developer at a small logistics firm has inherited a database on Azure Cosmos DB. Some of her queries run slowly, and she suspects that the way the previous team laid out the data is part of the problem. She already works with Claude and wonders whether an add-on exists that specializes in this particular database.

The Claude plugin marketplace on claude.com lists one, called Azure Cosmos DB Assistant. Its listing describes it as an "Expert assistant for Azure Cosmos DB" and names four areas: data modeling, query optimization, performance tuning, and best practices. Her slow queries fall under query optimization and performance tuning, and her doubts about the data layout fall under data modeling.

She can find the plugin's page at https://claude.com/marketplace/plugins/azure-cosmos-db-assistant, where the listing carries that description.